**What to confirm before federating an EKS pod with a token file**

Before configuring an Amazon EKS pod to authenticate to the Claude API with a token on disk, check two things about the cluster: that `kubectl` access is available, and that an IAM OIDC provider is enabled on it. These come on top of the usual AWS items, such as a workload with an attached IAM role and permission to create federation resources in the Claude Console. Both checks belong to the projected service-account token path of Workload Identity Federation.